**Q: I maintain our detection rules in JupiterOne, and I'm curious how much of that work I could do through Claude. What rule tools does the connector give me?**

The JupiterOne connector for Claude provides eight rule tools, in line with its Claude marketplace listing, which says you can create and evaluate detection rules in natural language. Going by their names, they fall into three groups. For creating and updating there are `create-inline-question-rule` and `update-inline-question-rule`. For looking at rules there are `list-rules` and `get-rule-details`. The remaining four concern evaluation: `evaluate-rule`, `list-rule-evaluations`, `get-rule-evaluation-details` and `get-rule-evaluation-query-results`. According to the listing, every action the connector takes runs with your existing JupiterOne user permissions.